**I've been told multiagent updates only change what you send. My agent uses `coordinator`, so I can send a minimal update, right?**

That advice doesn't cover your agent. In Claude Managed Agents (beta), merging applies only when the stored `multiagent` block and the update are both `multiagent_20261001`. Once `coordinator` is the type of the stored block, of the update, or of both, the update takes the place of the entire stored block. Whatever settings you didn't include fall back to their defaults, not to the values you had configured. For a `coordinator` agent, put every setting you want to keep into the update. The same goes for switching an agent between the two types, in either direction.